Personalization features in Claude are options that shape Claude's responses. They include memory, which lets Claude remember key details across sessions, and a preferred name. Custom styles are response styles that users create and apply, such as concise, detailed, formal, or casual. Language preferences cover multilingual support and language settings.